# Threat model: what an agent can touch through a local worker

This table covers a worker started with `ant beta:worker poll` for a local experiment against a self-hosted Claude Managed Agents server. A worker executes an agent's tools, and in this setup the agent's shell is unrestricted and runs under your own account.

| Asset | Exposure | Response |
| --- | --- | --- |
| Your files | The agent's commands read whatever you can read. | Prefer a disposable machine. Workers belong in a container or VM that holds nothing needing protection. |
| Keys in `.env` | They are readable when the worker shares a machine with the quickstart stack. | Again, prefer a disposable machine. |
| Server API key | It lands in the worker's variables if `ANTHROPIC_API_KEY` is set in the launching shell. | Open a new shell without it, and keep the key off worker machines. The worker's settings are `ANTHROPIC_BASE_URL`, `ANTHROPIC_ENVIRONMENT_ID` and `ANTHROPIC_ENVIRONMENT_KEY`. |
| Environment key (`sk-ant-oat01-...`) | The worker holds it and runs the tools of every session in one process. | Limit this worker to local experiments. |
| The `INPUTRC` file | The agent's file tools could rewrite it inside the working directory. | Store it elsewhere, such as `$HOME/.config/cma`. |

The `INPUTRC` file contains `$include /etc/inputrc` and `set disable-completion on`. Without it, shell completion swallows the tab characters in the agent's commands.

Two operational risks accompany the table. The admin CLI command `cma-server-admin bootstrap` displays the environment key a single time, and the key expires after 365 days. Record it in a secret manager with its `etok_...` ID and expiry, and replace it ahead of time. Also, this worker doesn't clone a session's repositories. The session proceeds without them and the client sees no error.